Saying that a vendor caused a defect, and beginning to look for another source as a result, carries commercial weight. For this reason Chain 5 of Anthropic's claude-for-manufacturing plugin waits for a human owner before anything is done with such a finding. The `supplier-quote-request` skill that receives the finding reads that approval from the data itself rather than presuming it was given. The payload that carries both the claim and its approval is the supplier-caused flag.